On her train commute, Amara, a freelance web developer, often thinks of small fixes for a client's site. She emails the ideas to herself and deals with them hours later at her desk.

She can work with Claude Code from her phone instead. Claude Code has a mobile app: she downloads the Claude app for iOS or Android and taps the Code tab.

Since Amara carries an iPhone, there is a second route. An iMessage plugin lets her send tasks to Claude Code from any Apple device. It ships in the official `claude-plugins-official` marketplace, and she installs it in Claude Code with this command:

```
/plugin install imessage@claude-plugins-official
```

A colleague with an Android phone would use the Code tab in the Claude app, because the iMessage plugin is for Apple devices.